A developer whose project exchanges healthcare data under the HL7 FHIR R4 standard may want Claude Code to have specialized knowledge of that standard while it works on the code. That knowledge comes from the FHIR Developer agent skill. The skill is made for Claude Code, and HL7 FHIR R4 is the healthcare data exchange standard on which it focuses.